A florist thinking about a loan asks Claude for a cash forecast. She expects to be asked for permission first, and she wonders whether she can base the borrowing decision on the result.

The cash-flow-snapshot skill in Anthropic's small-business plugin is read-only, so it has no approval gate before generating the forecast. It does carry a reminder, which Claude is told to give after delivery with the sources filled in:

> "This forecast is based on [sources listed]. It is not a substitute for accounting advice — verify with your bookkeeper before making financing decisions."

For the florist, the forecast arrives without an approval step, names the data it was built from, and directs her to her bookkeeper before she makes a financing decision.